**Q: I hold Storage Admin and Cloud KMS Admin on the project. Enough to create the Enterprise Frontier Safeguards bucket?**

No, that is two of the four roles you need. To set up a Google Cloud Storage bucket for customer-owned storage in Enterprise Frontier Safeguards (beta), you must be Project Owner or hold all of these on the project:

```text
roles/storage.admin
roles/cloudkms.admin
roles/iam.roleAdmin
roles/serviceusage.serviceUsageAdmin
```

You have the first two, so ask for `roles/iam.roleAdmin` and `roles/serviceusage.serviceUsageAdmin`. A partial set doesn't meet the requirement. Changing Google Cloud organization policies is a separate matter: that takes `roles/orgpolicy.policyAdmin` on the organization, which even Project Owner doesn't include.